Synthesizing eval inputs in the `/claude-api build-eval` workflow is never done cold. Before generating cases for a Claude application, the workflow gets three to five real examples from the developer, plus one sentence on what makes a case hard in that domain. The synthetic inputs are then produced as variations of those examples. They are not invented from the system prompt alone, since unanchored synthesis yields simplistic evals.